An IT lead at an engineering firm has been asked to add a mapping research tool to the team's Claude setup. Before agreeing, she wants a complete inventory of the tools it exposes, by exact name, for her internal documentation.

The tool in question is MAIA, a geospatial research engine for questions about places in the United States. Its connector for Claude offers 20 tools:

- `add_county_of_choice`
- `approve_step`
- `create_project`
- `find_county`
- `get_import`
- `get_project`
- `get_run`
- `get_upload_link`
- `import_rows`
- `list_projects`
- `list_skills`
- `maia_guide`
- `project_schema`
- `query_project`
- `respond`
- `save_skill`
- `save_to_maia_memory`
- `search_docs`
- `send_message`
- `stop_run`

MAIA's listing says that through the connector a user can start a county project, send follow-up requests, approve larger steps during a run, check progress, review layers and views, and save notes and reusable skills. She can copy the list above into her records as written.